**Checklist, please: what has to be in place before my first Claude Tag API call?**

The Claude Tag API, which reads and changes Claude Tag settings on Slack channels and workspaces, entered beta on October 23, 2026 with these requirements:

- **Organization:** Claude Enterprise. It was not available to Claude Platform (Claude Console) organizations.
- **Key:** an Admin API key that your primary owner creates in claude.ai.
- **Scope on the key:** `read:claude_tag` or `write:claude_tag`.
- **Beta header:** `experimental-claude-tag-2026-10-21`.
- **Endpoints:** under `/v1/organizations/claude_tag/`.

The date inside the header, `2026-10-21`, is two days earlier than the launch date, so copy the value exactly. Confirm the organization type first, since the other items won't help a Claude Console organization.